`denied` is the status that the Claude Enterprise Spend Limits API gives a spend limit increase request when an admin declines it. Denial closes that request but does not lock the member out: they can send a new one right away, because only a `pending` request, one still awaiting admin action, blocks another. The admin keeps their options too and can raise the member's spend limit directly at any time.